# How to use the plugin and mod additions in Claude Code 2.1.295

These steps apply to authors of Claude Code plugins, hooks and mods. A mod is extension code that calls `$` methods and draws interface elements such as `Button` and `Text`.

1. **Notify the user.** Call `$.ui.notify`, added in 2.1.295, to raise a native notification. It goes through the user's own notification setting and reports which channel sent it.

2. **Build richer list rows.** A mod's `Button` accepts children as of 2.1.295, either strings or `Text`. An entire row of a list can then be one pressable element with a chip or a dim detail inside it.

3. **Make a guarding hook strict.** For a command or HTTP hook, add `onFailure: "block"`. The action is then stopped when the hook fails to start, runs past its timeout, or exits with an unexpected code.

4. **Validate the plugin.**

```bash
claude plugin validate --strict
```

When the plugin's README has no install line, the command prints the line to paste. This is advice only, and it never changes the exit code, even with `--strict`.

5. **Watch for the settings warning.** `claude plugin install`, `claude plugin enable`, `claude plugin disable` and `claude plugin marketplace add` each write to a settings file. Version 2.1.295 made them warn when that file does not load.